**The `customize` option of Component View's `client.init()`**

`customize` is an object passed to `client.init()` in Component View, the embeddable mode of the Zoom Meeting SDK for Web. It accepts `video`, which holds `isResizable` and `viewSizes`; `meetingInfo`, an array whose values are shown below; and `toolbar.buttons`, a list of custom buttons that each carry `text`, `className` and `onClick`.

```javascript
customize: {
  video: {
    isResizable: boolean,
    viewSizes: { default: { width, height } }
  },
  meetingInfo: ['topic', 'host', 'mn', 'pwd', 'telPwd', 'invite', 'participant', 'dc', 'enctype'],
  toolbar: {
    buttons: [
      {
        text: 'Custom Button',
        className: 'custom-btn',
        onClick: () => {
          console.log('Custom button clicked');
        }
      }
    ]
  }
}
```